A chess-coaching app analyzes games with Claude Fable 5.2. Its router sometimes hands a session to Claude Opus 5, and a staff member replays saved sessions through a separate account. The developer wants to know whether the earlier reasoning comes along.

It's lost in both cases. Claude Opus 5 can't read Claude Fable 5.2's `thinking` blocks, so when a router or fallback makes that switch, later turns run without them. The API drops the blocks before the model receives them, the request succeeds, and the dropped blocks aren't billed.

The replay case depends on the account. The API drops Claude Fable 5.2 thinking blocks that another account produced. To keep the reasoning, replay each saved session through the account that produced it, or through an account linked to that one.